**The rollback step**

Rollback of a temporary incident spend raise in the Spend Limits API has two branches. A Claude Enterprise member who already had a per-user override (an individual cap) gets the limit that was recorded before the raise. A member who had none gets the new override deleted with `DELETE /v1/organizations/spend_limits/{spend_limit_id}`. If the member was added to an incident-responders group, the same rollback removes them with `DELETE /v1/organizations/rbac_groups/{rbac_group_id}/members/{user_id}`.